**Answering every tool request, even failed ones**

Each `tool_use` block, which is Claude's request to call a tool, should receive a reply even when the MCP (Model Context Protocol) server rejects the call. The reply in that case is a `tool_result` with `is_error` set. One failed query should be reported while the chat session keeps running, and errors should carry added context wherever the client crosses a process, MCP or model API boundary. These are the error-handling best practices given for the Rust client in the MCP "Build an MCP client" tutorial.